**How do I know when to stop looping over `/v1/organizations/users`?**

Read the `has_more` field. Every response from the Claude API's List Users endpoint (`GET /v1/organizations/users`) includes this boolean, which indicates whether there are more results in the requested page direction.

The direction matters. If you are moving forward with the `after_id` cursor, `has_more` tells you whether results remain after the current page. If you are moving backward with `before_id`, it tells you whether results remain before it.

A forward loop sends a request, processes the members in `data`, and while `has_more` is `true`, repeats with `after_id` set to the response's `last_id`. Once `has_more` is `false`, the loop ends.